When Claude Code can't process an attached PDF because it is locked or malformed, the repair happens on the file: strip its password or export it again from its original application, then retry. The advice printed with the error depends on how Claude Code is running. Interactive sessions prompt for a double press of Esc and another attempt, whereas non-interactive output recommends extracting or converting with a CLI tool such as `pdftotext`. The non-interactive messages begin `PDF is password protected` and `The PDF file was not valid`.